**Giving a research agent a sense of how much to spend**

A developer writes a custom agent loop on the Claude Messages API that gathers material and drafts a report over many steps. The developer wants one token figure that applies to the loop from start to finish. Claude Platform offers this as a task budget, which spans a full agentic loop. The figure is advisory, and the developer should plan with that in mind. It is set through the parameter `output_config.task_budget`.